A pharmacy group's data team, on Claude Enterprise, downloads a month of legacy report buckets, sums them in a notebook and sorts the totals by hand to find the biggest spenders per model. A subsidiary on Claude Console needs entirely separate code.

The beta Usage and Cost Analytics API (`/v1/organizations/analytics/usage` and `/v1/organizations/analytics/cost`) removes that labor. It returns every group with data, and it also offers what the legacy Claude Enterprise reports lack. `actor` (the identity behind a request) or `actor_type` can be grouped together with other dimensions such as `model`, on usage and on cost. `order_by` ranks rows by a chosen metric across the whole range, or orders them by time bucket. The same endpoints, parameters and fields serve Claude Console organizations, so one integration covers both. Breakdowns by claude.ai project and project tag are available if the organization has access to project tags.